# Troubleshooting: a session changed despite IAM deny rules on Claude Platform on AWS

**Symptom.** An IAM role on Claude Platform on AWS is denied `aws-external-anthropic:Create*`, `aws-external-anthropic:Delete*` and `aws-external-anthropic:Archive*`. Even so, it sent an event to a session, deleted a session resource or archived a session thread.

**Cause.** The HTTP method and the wording of a route do not always predict its IAM action. Writes inside an existing session all belong to `UpdateSession`, which none of the three wildcards match:

```text
POST   /v1/sessions/{id}
POST   /v1/sessions/{id}/events
POST   /v1/sessions/{id}/resources
POST   /v1/sessions/{id}/resources/{id}
DELETE /v1/sessions/{id}/resources/{id}
POST   /v1/sessions/{id}/threads/{id}/archive
```

The wildcards did catch the actions that operate on a whole session:

| Action | Route |
| --- | --- |
| `CreateSession` | `POST /v1/sessions` |
| `ArchiveSession` | `POST /v1/sessions/{id}/archive` |
| `DeleteSession` | `DELETE /v1/sessions/{id}` |

The two remaining session actions, `GetSession` and `ListSessions` (`GET /v1/sessions`), are reads.

**Fix.** Deny all four write actions: `CreateSession`, `UpdateSession`, `ArchiveSession` and `DeleteSession`. That covers every write route under `/v1/sessions`.

**If a session is still being stopped.** Check whether it runs in a self-hosted environment and whether the role has `ProcessEnvironmentWork`, the action that authorizes self-hosted workers to handle environment work items. A principal holding it can stop such a session even with the four denies in place.

**Related symptom.** A skill version appeared or vanished under the same policy. Version creation (`POST /v1/skills/{id}/versions`) and version deletion (`DELETE /v1/skills/{id}/versions/{version}`) map to `UpdateSkill`. Deny it along with `CreateSkill` and `DeleteSkill` to shut off all writes under `/v1/skills`.